To add one gateway toolset to a podcast network's episode-prep agent, an engineer plans a short update that lists only the new toolset, expecting it to be appended to what is already there.

Updates don't merge that way in Claude Managed Agents on Amazon Bedrock, which is in beta. Whatever an update sends in `tools` (`Tools` in the C# and Go SDKs) replaces the agent's tools. The request therefore has to carry everything in `tools` that the engineer wants to keep: the existing toolsets and their per-tool `configs` entries, as well as the addition.

One omission is easy to miss. Suppose an entry currently disables the tool that deletes audio files. If the update resends that toolset without the entry, the tool can become enabled. Reading the agent first, editing its full `tools` value and sending the whole value back keeps the entry in place.